Cleaning up old sandbox configurations in Claude Managed Agents (beta) usually means seeing which environments exist, inspecting one, and then either freezing or removing it. Freezing is called archiving: it leaves the environment read-only and allows no new sessions. In the Python SDK, each step is a call under `client.beta.environments`:

```python
# See all environments, then inspect one
environments = client.beta.environments.list()
env = client.beta.environments.retrieve(environment.id)

# Read-only, no new sessions
client.beta.environments.archive(environment.id)

# Remove it
client.beta.environments.delete(environment.id)
```